**Q: What's "Managed settings drop-in directory could not be read"? Same thing as the JSON parse error in Claude Code?**

They are different failures. Managed settings can be deployed as drop-in files under a `managed-settings.d/` directory. When that directory exists but Claude Code can't list it, the report is `Managed settings drop-in directory could not be read:` followed by the underlying error.

The parse error, `Managed settings document could not be parsed as a JSON object`, applies to a specific document that is present but unparseable, which can be one of those drop-in files. With the directory message, the problem is listing the directory itself, so read the underlying error printed after the colon to see what failed.